**What Claude Mythos 5.2 bills per million tokens**

Claude Mythos 5.2, a model limited to organizations verified through Anthropic's verification programs, is billed at $8 USD for a million input tokens and $40 USD for a million output tokens. Reading a million tokens from the prompt cache costs $0.20 USD on this model. Every one of those figures is below the Claude Mythos 5 equivalent, which is $10 USD for input, $50 USD for output and $1 USD for cache reads.